A code-review bot built on Claude Managed Agents has saved a jumble of notes: lasting style preferences mixed with remarks about bugs fixed long ago. Its maintainer holds the ID of the bot's memory store and the IDs of two past sessions, and wants a cleaner store centered on style.

Creating a dream does this. Dreams, in research preview on the Claude API, turn an existing memory store and session transcripts into a new, reorganized store. In the Python SDK:

```python
dream = client.beta.dreams.create(
    inputs=[
        {"type": "memory_store", "memory_store_id": store_id},
        {"type": "sessions", "session_ids": [session_a, session_b]},
    ],
    model="claude-opus-5-6",
    instructions="Focus on coding-style preferences; ignore one-off debugging notes.",
)
print(dream.id)  # drm_01...
```

The `inputs` list holds the store and the sessions, and `model` selects what runs the pipeline. `instructions` is optional. Here it directs attention toward style and away from one-off debugging notes.